**Q: The whole team lives in our Jira ticket, so pasting the full launch review memo there should be fine as long as the privilege header stays on, right?**

No. The launch-review skill in the product-legal plugin of Anthropic's claude-for-legal repository warns that posting the full privileged memo to a Jira or Linear ticket widely shared with engineering, PMs and other non-legal roles may waive privilege. Its instruction is direct: "Don't paste the full memo into a broadly-shared ticket." The skill also treats a header as no protection once a document goes outside the privilege circle. For the ticket, use the separate redacted comment block that the skill has Claude produce under the header `## SAFE TO POST TO TRACKER (non-privileged)`.